**Comment-related refusal messages: wording varies**

The two comment-related refusal messages on the Security posture page look alike, and claude.ai can display them in different wording or in another language. They are told apart by what they say and by when they appear: one reports a comment no longer shown for the organization, after **Attest** is clicked, and the other reports a comment that couldn't be loaded, where **Attest** cannot be clicked. For an accepted risk on an automatic control or an information-only control, the messages say "accepted risk" in place of "attestation" and "reason" in place of "comment."